**How do I change the level of desktop telemetry that Claude Desktop exports? I'd also like to know if "off" is an option.**

Use `otlpDesktopLogLevel`, the enum managed configuration key for the desktop telemetry export level. Claude Desktop v1.9255.0 (2026-05-26) added it with five values, and `off` is one of them. The other four are `error`, `warn`, `info` and `debug`.

That name is for MDM deployment through a plist or the registry. For a local JSON file or bootstrap remote configuration, write `desktopLogLevel` inside `otlp`. This example picks `warn`:

```json
{
  "otlp": {
    "desktopLogLevel": "warn"
  }
}
```